**Attributing spend to individual people behind a gateway**

Renée administers Claude access for a media company. Traffic passes through the Claude apps gateway and then through an internal proxy that tallies costs. The proxy can't tell one employee from another, so she estimates each department's share in a spreadsheet every month.

The fitting option is `forward_user_identity`, an apps gateway setting added in Claude Code 2.1.233 (August 14, 2026). It sends the signed-in user's identity as headers, so that a proxy behind the gateway can attribute spend per user.

Two conditions apply. The setting is opt-in, so identity isn't forwarded this way until Renée turns it on. It was also added on Anthropic upstreams, meaning gateway routes that lead to Anthropic. Once it is enabled there, her proxy can read the headers and record costs for each person.